Testers of a React training portal report that the meeting toolbar falls off the screen during full-page Zoom sessions. The developer on call needs a styling fix.

For the Zoom Meeting SDK's Client View, the full-page interface, the `build-zoom-meeting-sdk-app` skill in the Zoom plugin in Anthropic's anthropics/knowledge-work-plugins repository says to scale the Zoom UI down. It fixes `#zmmtg-root` in place at `100vw` by `100vh`, applies `scale(0.95)` from the top center, and marks every declaration `!important`.

```css
#zmmtg-root {
  position: fixed !important;
  top: 0 !important;
  left: 0 !important;
  right: 0 !important;
  bottom: 0 !important;
  width: 100vw !important;
  height: 100vh !important;
  z-index: 9999 !important;
  transform: scale(0.95) !important;
  transform-origin: top center !important;
}
```

The skill calls the `z-index: 9999` line critical for single-page apps such as React and Next, because it keeps Zoom's UI from sitting behind the app shell or overlays.